The `id` on a `server_tool_use` block, such as `srvtoolu_01HxbWnMRmbWyMfUtJKC45rA`, is the key for finding that call's output in the Claude API. The result block repeats the value in `tool_use_id`, and that equality is the pairing rule; position is not. When Claude calls a server tool (run by Anthropic) and a client tool (run by your code) in one turn, the call is in the first response and the result is in the second, which does not include the `server_tool_use` block again.